After Claude edits a slide in PowerPoint or a document in Word, Claude for M365 checks how the result looks, and before a change to legal language in Word it checks Claude's reasoning. Outlook has three comparable tasks: rewriting a passage selected in a draft, learning writing style from recent sent mail on each occasion the user agrees to it, and learning draft preferences from edits to drafts, which happens only while that learning is on. Each task is carried out by a call to the same model endpoint that handles chat. These calls are the add-in's helper requests.